**Customer access token compared with the operator's credential**

A customer's own OAuth access token is one of two ways to bill in Linked billing, the Claude Platform beta. The token counts as the app's operator service account, yet it can bill only the customer it was issued for, and it expires within 1 hour. In the alternative path, the operator service account authenticates with its own credential and names a customer's user profile to say who is billed.